**Why "already shown above" is a poor shortcut**

A developer of a recipe research bot on the Claude API noticed duplicate passages in search results and wrote a quick patch. Any repeat became the words "already shown above", and the patch also rewrote results from earlier turns to shrink the history.

Both halves should be undone. Swapping a repeated passage for a pointer carries a risk: the model may search again, or it may drop facts it needed. Results from earlier turns should be left as they are.

The safe form of deduplication works within a single search result. When that result prints a passage more than once, because it holds one list per sub-query, the tool prints the passage one time in full, tags it with the queries that returned it, and keeps the label the model cites it by. No placeholder is left where the repeat used to be.